An engineer on a running coach app has budgeted a sprint for device verification and a timer that refreshes credentials, assuming that calling Claude without an embedded key means building that handshake by hand.

With Claude for Foundation Models, the beta Swift package for Apple's Foundation Models framework on the OS 27 betas, none of that code is needed. Choosing App Attest authentication is sufficient:

```swift
ClaudeLanguageModel(
  name: .sonnet5,
  auth: .appAttest(clientID: "clid_...")
)
```

On the app's first use of Claude on a device, three things happen. The app asks Anthropic for a challenge, attests the device through Apple's `DCAppAttestService`, and trades the verified attestation for an access token. The package performs this sequence automatically and fetches new tokens as old ones expire. The engineer's work is the setup: adding the App Attest capability in Xcode and registering the app in the Claude Console for its client ID.